**Two groups, one label**

While reviewing his retail chain's Claude Enterprise organization, Kwame finds two permission groups both called "Store Managers". A colleague's script had relabeled one of them, and Kwame had expected the second use of the label to be refused.

That outcome is allowed. With the Claude API's beta Update RBAC Group endpoint (`POST /v1/organizations/rbac_groups/{rbac_group_id}`), the `name` of an RBAC (role-based access control) Group is not uniqueness-enforced, so more than one group can carry the same name. The stated constraint on the string is its length, 1 to 255 characters.

Kwame now tracks groups by their `id`, such as `rbac_group_012rppKaSVsmTo6NqRDXQXNF`, and adds his own duplicate check to the script. He renames one group to "Store Managers North" through the same endpoint. That step requires a Claude Enterprise organization and a group whose source type isn't `"scim"`, since groups provisioned by an identity provider can't be modified via the API.